Hundreds of requests can go out from a coding agent in a single session, and ordinarily each one carries every earlier message and tool result again. The repetition matters once a conversation has grown to hundreds of thousands of tokens, because retransmitting it all delays the point at which Claude begins to respond. That wait is measured as time to first token, or TTFT. Anthropic's Messages API feature for shortening it is message threads.